**When do MCP skills become the default for Team and Enterprise?**

January 21, 2027. On that date, MCP skills turn on by default for Team and Enterprise plans. The feature, also called Skills over MCP, lets an MCP server provide skills to Claude Code alongside its tools, whether the server is a claude.ai connector, one you added, or one from a plugin.

The feature also has version minimums: Claude Code v2.1.331 or later for MCP skills, and v2.1.347 or later for skills from claude.ai connectors. The Claude Code documentation describes who the change affects and how to keep MCP skills off.